A developer maintains an architecture map for a gardening advice app. Each outbound API call gets a label with its path and data handling terms. One call has Claude read a seed supplier's growing guide from a link, and he needs to know which path the terms for that capability attach to.

The capability is the web fetch tool, with which Claude retrieves webpages and PDFs. Its data handling terms apply to the `/v1/messages` endpoint used with the `web_fetch` tool. Those terms are eligibility for zero data retention (ZDR), with restrictions for Covered Models, and no HIPAA eligibility. With the Anthropic Python SDK, the call to label looks like this:

```python
client = anthropic.Anthropic()

response = client.messages.create(
    model="claude-opus-5-6",
    max_tokens=4096,
    messages=[{"role": "user", "content": "Summarize https://example.com/article"}],
    tools=[{"type": "web_fetch_20250910", "name": "web_fetch"}],
)
```